An expired cache entry, or a prompt that falls below the minimum cacheable length, can leave a Claude Messages API request with nothing to read from the prompt cache even though it matches the request before it. Cache diagnostics exposes this situation when the turn supplies the earlier response's real `id` as `previous_message_id`. The response reports few or no tokens in `usage.cache_read_input_tokens`, while `diagnostics` comes back `null` because the comparison found no change in the request.